The fto-triage skill in Anthropic's claude-for-legal ip-legal plugin warns that reading its freedom-to-operate triage is reading something about patents, and that this can, in some circumstances, factor into a later willfulness analysis. That is one reason the output is marked privileged when a lawyer uses the skill and framed as research to take to counsel when a non-lawyer does. The skill also says not to discuss specific patents it surfaces outside privileged channels.